**Q: I just came across the Things (AppleScript) extension for Claude Desktop. I assumed it only lets Claude read my task list and can't actually change anything. Is that right?**

No, it does more than read. According to its Claude marketplace listing, the Things (AppleScript) extension lets you create, manage and organize your tasks directly from Claude conversations. The features it names include creating to-dos, projects, areas and tags, along with managing your task workflow.

In practice, that means a conversation in Claude Desktop can lead to a new to-do or project in the Things task manager, not just a report on what is already there. The extension does this work through AppleScript automation between Claude Desktop and Things.